**Is `plugin_ids` from the Claude Tag bundle plugins endpoint sorted alphabetically? And I figured it's null when a bundle has nothing in it, right?**

No on both counts. Get Bundle Plugins, the beta Claude API endpoint `GET /v1/organizations/claude_tag/bundles/{bundle_id}/plugins`, returns a `BetaClaudeTagBundlePlugins` object, and its `plugin_ids` field lists the Plugin identifiers in the order the Bundle holds them. The sequence you see is the Bundle's own ordering.

When the Bundle holds no Plugins, `plugin_ids` is an empty array:

```json
{
  "bundle_id": "capp_011CZkZjLP1cWxj5EtMmdgbq",
  "plugin_ids": [],
  "type": "bundle_plugins"
}
```

Code that needs to detect a Bundle without Plugins should test for an array of length zero.